A sports-statistics chatbot ran cleanly for months. The week its developer switched on step-by-step reasoning for harder questions and added a spending cap, requests began to fail:

```text
thinking.adaptive.budget_tokens: Extra inputs are not permitted
```

Claude API requests that use thinking are subject to limits that apply when thinking is used. Anthropic's Thinking configuration reference covers those limits, and the developer should check the existing request against it before enabling thinking.

Here, adaptive thinking takes no token budget, so the developer removes `budget_tokens` and sets effort instead. Other rules also produce 400 `invalid_request_error` responses. Thinking blocks may appear only in `assistant` messages. A request can't end with an assistant message whose last block is thinking. The `display` value `"updates"` needs the `thinking-display-updates-2026-08-18` beta, and `"titles"` needs the `thinking-display-titles-2026-12-01` beta.